**One request with memory, thinking and context editing**

Persistent notes, extended thinking and automatic clearing of old context can all be set on a single Claude API request. In Python, `tools` carries the memory tool, `thinking` enables extended thinking, and `context_management` holds the list of clearing strategies under `edits`. A Claude Cookbook tutorial for Claude Sonnet 4.6, dated May 22, 2025, sent this through `client.beta.messages.create`, since memory and context management were in beta, and required the flag `context-management-2025-06-27`.

```python
client.beta.messages.create(
    model="claude-sonnet-4-6",
    messages=messages,
    tools=[{"type": "memory_20250818", "name": "memory"}],
    thinking={"type": "enabled", "budget_tokens": 10000},
    context_management={"edits": [...]},
    betas=["context-management-2025-06-27"],
    # other arguments left out
)
```